**Q: Do skills in a Claude plugin only run if I call them by name?**

They don't. A skill is the part of a Claude plugin that holds the knowledge and workflows shaping how Claude works, and it can start in two ways. Claude reads each skill's description and draws on the skill when that description matches what you're working on. You can also invoke one directly by typing / in your prompt and choosing it from the slash menu.

Skills vary widely in size. One might be a few lines stating a formatting preference, another a detailed methodology covering your full review framework, and a third a structured workflow. Plugins are available on all paid Claude plans.